**After updating, Claude Code won't even launch on one of our Linux boxes. It worked last month. Where should I look?**

Start with memory settings and emulation. Claude Code 2.1.339 (December 7, 2026) changed what it needs in order to start on Linux, and three conditions were named under which it may fail to launch:

- The system has `vm.overcommit_memory=2`.
- The `ulimit -d` value is under 7 GB; some values in that range cause the failure, not necessarily all.
- The x64 build is running under Rosetta with Rosetta's cache on.

These were described as conditions where startup "may" fail, so a machine matching one won't always be affected. Compare the broken box against all three, and run `claude --version` on a working one to see whether the versions differ.